**The Message Batches API: what it is and where its limits lie**

The Message Batches API is the part of the Claude API that accepts many Messages API requests at once and works through them asynchronously. Its endpoint is `POST /v1/messages/batches`. A client submits a group of requests, called a batch, and collects the answers later instead of waiting on each call. In exchange for that delay, the work is billed at 50% of standard prices, and the reduction applies to all token usage in the batch.

Size is bounded in two ways. One batch holds at most 100,000 requests or 256 MB. A job made of short prompts is likely to meet the request count first, while a job made of large inputs may meet the size limit with far fewer requests. Work beyond either bound has to be divided across several batches.

Timing has a typical value and a ceiling. Most batches finish within 1 hour, and processing takes 24 hours at most. An application that needs an answer within seconds is therefore a poor match, whereas an overnight summarization run fits well.

Results do not stay available forever. They can be retrieved for 29 days, and the count starts when the batch is created, not when it finishes. A batch that takes a full day to process leaves about 28 days for collection. Applications that want the output for longer should read the results within that window and store them on their own side.